A history teacher who records a weekly show about local archives wants to keep the whole job in one place, from getting ready to record through to putting an episode out, and she already uses Claude for other work. She wonders whether a video and podcast service can be linked to Claude.

Riverside fits that need. It is an end-to-end platform for creating videos and podcasts, meaning it covers the process from start to finish. The Claude marketplace lists it as a connector, a link that lets Claude work with an outside service, under the line "Prep, edit, clip, and publish your videos and podcasts". Those four verbs name the stages it covers. To set it up, she opens the Riverside listing and selects "Add to Claude", which opens in a new tab.